**Q: I copied `claude-haiku-4-5` from our Claude Platform on AWS setup into a Bedrock config. Both are AWS, so it's the same ID, right?**

No. Each of the three AWS routes to Claude Haiku 4.5 has its own model ID:

- Claude Platform on AWS: `claude-haiku-4-5`
- Amazon Bedrock: `anthropic.claude-haiku-4-5`
- Amazon Bedrock (bedrock-runtime): `global.anthropic.claude-haiku-4-5-20251001-v1:0`

The string you copied belongs to Claude Platform on AWS. On Amazon Bedrock the ID gains the `anthropic.` prefix. On the `bedrock-runtime` endpoint, which serves the InvokeModel and Converse APIs, the ID is the long Bedrock-style form that includes the snapshot date and ends in `-v1:0`. Work out which Bedrock route your config targets, then pick the matching Claude Haiku 4.5 ID.